A freight brokerage runs a shipment-tracking agent on Claude Managed Agents. Its administrator, Deepak, gets an email saying that the agent has been flagged, and his first impulse is to comb through the company's own application logs for the bad run.

Risk detection, the Managed Agents feature that flagged the agent, has already collected its findings. Deepak can reach them in two ways. He can click **Review flagged agent** in the email, or he can go to the **Risk detection** page and select the risk there.

Either route leads to the agent's findings, grouped by session. That grouping tells Deepak which session each finding belongs to, so he can expand a finding and start reading about the right run.